# Comparing Scope Suffixes Across Zoom Endpoint Groups

Granular Zoom OAuth scopes take the shape product:action:resource, with an optional `:admin` or `:master` at the end. The scope `phone:read:voicemail`, for instance, also appears as `phone:read:voicemail:admin` and `phone:read:voicemail:master`. Which forms an endpoint accepts varies, as shown by `granular-scopes.md`, the endpoint-to-scope reference in the OAuth skill of the partner-built Zoom plugin for Claude in Anthropic's knowledge-work-plugins GitHub repository.

| Endpoint or group | Unsuffixed | `:admin` | `:master` |
|---|---|---|---|
| Zoom Phone, "Get user's voicemails" | Yes | Yes | Yes |
| Zoom Phone, "Get account voicemails" | No | Yes | Yes |
| Zoom Phone, every Zoom Rooms endpoint | No | Yes | Yes |
| Zoom Revenue Accelerator, Accounts and Conversations (all but the playlist endpoint) | Yes | Yes | No |
| Zoom Revenue Accelerator, "Get a user's playlist" | Yes | No | No |

The two voicemail rows share a base scope, `phone:read:list_voicemails`. A user's voicemails can be listed with any of its three forms, while the account listing is limited to the suffixed two. The Zoom Rooms endpoints under Zoom Phone follow the account-listing pattern without exception.

Zoom Revenue Accelerator, whose scopes begin with `zra:`, drops a different column. Its Accounts and Conversations endpoints have no `:master` scopes at all. "Get indicators settings" is typical, with `zra:read:indicator` or `zra:read:indicator:admin`. The playlist endpoint is the narrowest case, since its only listed scope is `zra:read:list_conversation_playlists`.